Archiving an email from a Home Screen button is the kind of change a Claude-made widget can perform in a connected app when its permission sheet said "Can read and make changes." That sheet is where the user taps "Allow" in the Claude app. Until then, a custom widget holds off on connectors, location, Claude, and outside websites; afterward it can use them with the app closed. Custom widgets in Claude for iOS are in beta for Pro, Max, and Ultra plans.